**Who signs off on a change Claude wrote?**

Dev, a team lead, notices that a colleague asked for a fix in Slack and later approved the resulting pull request herself. He expected that to be blocked, since she started the work.

With Claude Tag, which hands back changes to GitHub repositories from Slack, anything Claude opens is authored by the Claude GitHub App rather than by the requester. Claude can't approve a pull request it opened, but the person who asked for it can. If Dev wants another person to look as well, a second approval on Claude's pull requests can be required as a separate step. Approval is also distinct from merging: to keep Claude from merging, he turns on branch protection rules that restrict who can merge, which apply to Claude too.